**I assumed listing a Managed Agents session's events was a long-poll that waits until something new arrives. Mine comes back right away. Is it broken?**

It's behaving correctly. In Claude Managed Agents, `GET /v1/sessions/{id}/events` is an ordinary paginated GET, and it responds immediately. The server does not hold the request open the way a long-poll would.

Two query parameters control what you get: `limit`, which defaults to 1000, and `page`. To pick up later events by polling, your code has to issue the request again. If you actually want events pushed to you as they occur, use the separate Server-Sent Events endpoint, `GET /v1/sessions/{id}/events/stream`.